**Q: How does a command in a Cowork plugin get hold of arguments, file contents or live shell output?**

Legacy commands, the Markdown files in a plugin's `commands/` folder, have syntax for each, as listed in Anthropic's create-cowork-plugin skill. `$ARGUMENTS` captures all arguments as a single string, while `$1`, `$2` and `$3` capture positional arguments. The `@path` syntax includes a file's contents in the command context, and it combines with arguments: the skill's example command uses `@$1` to include the file named by the first argument. For dynamic context, an exclamation mark followed by a command in backticks executes bash inline:

```markdown
!`git diff --name-only`
```